Claude's file creation feature builds spreadsheets from a user's description, with working formulas and multiple sheets. When Anthropic announced the feature on September 9, 2025, it gave three examples of spreadsheets that a user might ask for: financial models with scenario analysis, project trackers with automated dashboards, and budget templates with variance calculations.